The notebook `patterns/agents/latency_multi_agent.ipynb` in the `anthropics/claude-cookbooks` repository is the Claude Cookbook recipe titled "Multi-agent teams under latency pressure and budgets". It contains working code that applies two changes to a team of agents: a message saying that time matters and a display of elapsed time. When Anthropic measured those changes on a team, the lead agent rarely started helpers, which is worth knowing when reading the team result.